# Worked example: what two cached calls cost on the Claude API

A demo in the Claude Cookbook's cost optimization guide (August 9, 2026) asked an Opus model two follow-up questions about one insurance claim. The system prompt and tool schemas weighed about 13K tokens and were identical on both calls. Such content suits prompt caching, in which the Claude API temporarily keeps a processed prefix server-side and reuses it, provided the prefix block is unchanged.

Each request passed `tools` together with `tool_choice={"type": "none"}`. That combination held the tool definitions in the prefix while the answers came back as prose, with no tool calls. The cached variant added `cache_control={"type": "ephemeral"}` at the top level of the request.

| Run | Input | Cache write | Cache read | Output | Cost |
|---|---|---|---|---|---|
| No caching, call 1 | 13099 | 0 | 0 | 17 | $0.0659 |
| No caching, call 2 | 13129 | 0 | 0 | 126 | $0.0688 |
| Auto cache, call 1 | 2 | 13097 | 0 | 13 | $0.0822 |
| Auto cache, call 2 | 2 | 26 | 13097 | 82 | $0.0088 |

The first cached call cost more than its uncached counterpart because writing to the cache carries a premium. A five-minute cache is written at 1.25× the normal input rate, and a one-hour cache at 2×.

On the second call the premium was recovered. All 13097 tokens came back as cache reads, which are billed at a fraction of the input rate. The fraction varies by model: it was 0.1× on the models in that notebook and is lower on some newer ones.

The totals were $0.1347 without caching and $0.0910 with it, so the cached conversation was 32% cheaper after only two calls.